Diego, a video editor at a training company, gets a `video.yuv` file from an engineer's Zoom bot. He wants to preview it and then hand an ordinary MP4 to his team.

The file is raw video from the Zoom Meeting SDK for Linux, and it has no header, so its format goes on the command line. The Zoom plugin's Linux guide previews it with ffplay and converts it with ffmpeg:

```bash
ffplay -video_size 640x360 -pixel_format yuv420p -f rawvideo video.yuv
ffmpeg -video_size 640x360 -pixel_format yuv420p -f rawvideo -i video.yuv -c:v libx264 output.mp4
```

`-video_size WxH` gives the frame dimensions, and the guide says to check the output filename for them, so Diego should confirm that 640x360 matches his file. `-pixel_format yuv420p` is the I420/YUV420 planar format. `-f rawvideo` means raw video input with no container.